**One-shot `-p` mode needs a foreground eval**

`-p` starts a one-shot headless run, and any background work is stopped at the moment that run ends. For `/claude-api hillclimb`, the loop that re-scores a Claude-powered app on a fixed eval, this means the eval has to execute in the foreground. SDK sessions that remain open are also headless but follow the interactive pattern, launching the eval command through a `Bash` call with this setting:

```
run_in_background: true
```